A startup that wants to add Claude models through a single integration is pointed to the Claude API. One that wants to describe a need and have a tool work across its code to build, debug, and ship the result is pointed to Claude Code. For creating its own production agents, the match is Claude Managed Agents. Anthropic presents these three products together on the page for its early-stage founder program, Claude Startups.